Executing actions through the company's APIs, answering product questions and guiding users through complex workflows were the planned abilities of an agentic system that a sales engagement company described as its next step. The plan sat within a philosophy that its AI Product Lead, Tyler Phillips, summed up as "human plus AI versus replacing humans," with Claude in the role of teammate. Anthropic's customer story presents both the plan and the philosophy as Apollo's.